A pull request for a car-repair diagnostic chatbot adds a second Claude model. Its handoff function swaps in a shorter system prompt, removes two tools and filters out every block whose `type` is `"thinking"`. The reviewer wants to know which of these is safe.

Under preserved thinking on the Claude API, a replayed `thinking` block faces a prefix check: is the conversation before it unchanged? Changing the request's `model` field is not an edit, but the handoff's extra steps are. Two rules apply:

- Wherever one model prefix-checks another model's thinking blocks, send identical `system` and `tools` to both. The shorter prompt and the removed tools break this rule.
- Never strip thinking on the switch. The filter can surface as `predecessor_missing`, and it is unnecessary, because a block that the current model cannot read is dropped rather than rejected.